Why did sending a message fail in one session when it went through in another? Marek, a freelance developer automating quotes for a print shop, asks this after a plain session with nothing from Amazon S3 attached returns a failure.

The behavior of Send Events (`POST /anthropic/v1/sessions/{session_id}/events`) in the beta Managed Agents API on Amazon Bedrock depends on what the session holds. In a session with no S3 resource and no S3 skills folder, the request can wait for the session's sandbox and fail if the sandbox does not start. By contrast, in a session that has an `s3_mount` or `s3_object` resource, the request does not wait and still succeeds when the sandbox does not start.

Marek's session has neither an S3 resource nor an S3 skills folder, so his client has to allow for a request that waits and for one that fails.